**Where are storage failures for agent outputs reported?**

*I'm writing a collector for a self-hosted Claude Managed Agents server. If the server can't store something that the agent wrote, I'd like to log it. I don't know where to look, or at what point.*

Look in the session's events. Events of type `session.error` report any outputs that your server couldn't store. List them with both betas, `managed-agents-2026-04-01` and `self-hosted-files-2026-12-09`.

The check goes in the middle of the collection sequence. After the agent's turn ends, wait for `session.files_synced` (the preview event that marks a turn's outputs as copied), then list the `session.error` events, and then list and download the files. Deleting the session deletes its outputs, so leave that until the end.